**Q: My Claude Code status line has `caching_observed: true` but `warm: false`. Aren't those contradictory?**

They answer different questions, so both can hold. In the `prompt_cache` object (Claude Code v2.1.251 or later), `caching_observed` looks at the whole session: did any response report cache tokens? A `false` there means prompt caching is off, or your provider or gateway doesn't report cache tokens.

`warm` looks at the present: is the cached prefix still inside its TTL, the cache lifetime? It is also `false` when the last response reported no cache tokens, even though `caching_observed` remains `true` from earlier responses.